**Features still limited after switching organizations**

A member switches to a different organization in Claude Desktop and finds that some limits are still in place. Quitting the app and opening it again resolves this. The behavior is expected for members of a Claude Enterprise organization who use Cowork on a managed computer: the app holds on to certain restrictions until its next restart, regardless of the organization selected, once it has run under the HIPAA configuration.